Of the two fields that carry the session ID in a `session.status_idled` webhook from Claude Managed Agents, `data.session_id` is the one to read. It is named for the resource it points to. Its neighbor `data.id` holds an identical string in this sample `data` object, yet it is deprecated:

```json
{
  "type": "session.status_idled",
  "id": "session_01XYZ...",
  "session_id": "session_01XYZ...",
  "organization_id": "8a3d2f1e-...",
  "workspace_id": "c7b0e4d9-..."
}
```

Matching values do not make the fields equally good choices, and handlers should take the session ID from `session_id`.